**Bundle deletion, spend limits and Slack connections in Claude Tag**

The Claude Tag API, in beta for Claude Enterprise organizations, manages Claude Tag in Slack but does not cover these three jobs:

* deleting a Claude Tag Bundle
* managing Claude Tag spend limits
* connecting or disconnecting a Slack workspace or Enterprise Grid

Each of them is performed in claude.ai. The list isn't exhaustive, since other tasks, such as changing the organization's Slack defaults, also stay there.